A freelance developer named Tomás is writing his first script against a client's cloud wiki and isn't sure which address to call or how to sign in.

The endpoint reference in the confluence-api skill, part of the confluence plugin in Anthropic's claude-tag-plugins repository, sets this out for the Confluence Cloud REST API. Every request goes to `${CONFLUENCE_BASE}`, which is the site's `/wiki` root, for example `https://your-domain.atlassian.net/wiki`. Requests carry these headers:

```
Authorization: Basic <base64(email:api_token)>
Accept: application/json
Content-Type: application/json
```

The first is Basic authentication built from an email address and an API token, and `curl -u` handles the encoding. `Content-Type` belongs on any request with a body, so Tomás can leave it off a plain read:

```
curl -u "email:api_token" -H "Accept: application/json" \
  "${CONFLUENCE_BASE}/api/v2/pages"
```